**Worked example: following one API request that uses a Claude Code network secret**

Suppose a developer on the Team plan works in an Anthropic-hosted Claude Code cloud environment and wants Claude to call an API that requires a token. Network secrets, the Claude Code feature for storing an API key or token on a cloud environment, are generally available to her, as they are on the Pro, Max and Ultra plans in Anthropic-hosted environments. Had her organization been on the Enterprise plan, it is Owners who can add network secrets.

The sequence runs as follows.

1. The developer stores the token as a network secret on the environment and lists the API's host.
2. She starts a session in that environment. Any session there will do, because the secret is stored on the environment.
3. Claude sends a request to the API from the session's virtual machine (VM). The token is not in the VM, and Claude does not see it.
4. The request leaves the VM. Anthropic's agent proxy adds the token at this stage, because the destination is a host she listed.
5. The request continues to the API with the token added.

Now change one detail and suppose that Claude sends a request to a different host, one that the developer never listed. The agent proxy adds the key only if the request goes to a listed host, so this request gets no token. In both cases the token remains outside the session's VM, and in the first case Claude has used it without ever seeing its value.